**Q: I'm designing the UI for an MCP client. When a server asks the user for input, what should my dialog show besides the fields?**

Show three pieces of context clearly: which server is asking, why the information is needed, and how it will be used. That is how Model Context Protocol (MCP) clients present elicitation requests, the requests a server sends when it needs information from the user.

A form mode request gives you two parts to work with. The message explains the purpose, and the schema provides structure and validation:

```json
{
  "mode": "form",
  "message": "Please confirm your Barcelona vacation booking: flights June 15-22, beachfront hotel, total $3,000.",
  "requestedSchema": {
    "type": "object",
    "properties": { "confirmBooking": { "type": "boolean" } },
    "required": ["confirmBooking"]
  }
}
```

Display `message` as the explanation, and build the input form from `requestedSchema`.